# Troubleshooting: an Agent SDK session ends at startup after you enable the sandbox

**Applies to:** the TypeScript Agent SDK (`@anthropic-ai/claude-agent-sdk`), when `query()` receives `sandbox: { enabled: true }`.

**Symptom.** The session stops at startup. The message loop receives a `result` message whose `subtype` is `"error_during_execution"`, and in a single message `query()` call the loop then throws.

**Cause.** The sandbox, which restricts the commands that the agent executes, failed its startup check. It depends on platform support, and a Linux machine also needs tools like `bubblewrap` and `socat`. The `failIfUnavailable` setting defaults to `true`, so a failed check stops the session.

**Diagnosis.** The `errors` field of the result message holds the reason. Log it inside the loop, and put the loop in a try block so that the program continues past the throw:

```typescript
import { query } from "@anthropic-ai/claude-agent-sdk";

try {
  for await (const message of query({
    prompt: "Run the unit tests",
    options: { sandbox: { enabled: true } }
  })) {
    if (message.type === "result" && message.subtype === "error_during_execution") {
      console.log(message.errors);
    }
  }
} catch (error) {
  console.log(`Session ended with an error: ${error}`);
}
```

Don't look for a sandbox-specific error class in the catch block. `AbortError`, the class for abort operations, is the only error class in the SDK's typed API. Failures such as the Claude Code process exiting or failing to launch come with no SDK class to match on, and the SDK's troubleshooting guide lists them by message, with a cause and fix for each.

**Fix.** On Linux, check that tools like `bubblewrap` and `socat` are installed. If running without a sandbox is acceptable, set `failIfUnavailable: false`. Commands then execute unsandboxed, and a warning is written to stderr.